The payroll-prep skill in Anthropic's Small Business plugin tells Claude how to present its flags. They are grouped by person, not by flag type, because an owner thinks in terms of people. The people are ordered by the size of the open question: unknown hours first, large dollar variances next, and everything else after that. Claude is to ask about each flag separately and record the answer, since batching them into one confirmation leads the owner to skim.